**Code review: latency instrumentation for a Claude API agent**

*Change under review:* adds one timer named `ttft` around each Claude API call in the agent loop and reports its average as "latency".

**Comment 1: the headline number is the wrong unit.** Latency should be judged per completed task, on the wait our users feel. A per-call figure misses most of that. Please report the task total, and keep the four standard measures available to explain it: time to first token, time to first visible output, time to finish, and output speed.

**Comment 2: `ttft` is ambiguous.** Some readers will take it as the first token of any kind, thinking included. Many others use the same abbreviation for the first output after thinking, which is time to first visible output. Reading the code, this timer stops at the first text. Rename it to say so, and add a second timer for the true first token. On requests where the model thinks first, usable output waits until thinking finishes regardless of the thinking display setting, so the two values can differ by many seconds.

**Comment 3: nothing records time outside the model.** Between calls the loop runs tools, crosses the network, may sit in a queue, may compact context or retry after a rate limit, and does its own processing. All of that belongs to the "everything else" portion of task time and is invisible in this patch.

**Comment 4: define output speed before adding it.** The follow-up ticket proposes tokens per second (OTPS). Compute it between the first token and the last, and include thinking tokens in the count.